A safety classifier can decline individual requests inside a Claude batch, which is a group of Messages API requests run asynchronously. A developer who filters the batch results by type alone will not see those declines, because they are reported as `succeeded`. The signal sits one level deeper, in the message's stop reason. For a declined request, `stop_reason` has the value `refusal`, so that field is the one to read.